**Q: I already handle error results from my Claude Agent SDK agent, and it logs them fine, but the script still crashes with an exception right after. And once it died with no result at all. What gives?**

Both behaviors are expected. A single-shot `query()` call yields the error result and then raises in Python or throws in TypeScript. Connection or process failures produce no result message, so the exception is your only signal. Wrap the loop in `try`/`except` or `try`/`catch`:

```typescript
import { query } from "@anthropic-ai/claude-agent-sdk";

try {
  for await (const message of query({ prompt: "Summarize this project" })) {
    if (message.type === "result") {
      console.log(message.subtype);
    }
  }
} catch (error) {
  console.log(`Session ended with an error: ${error}`);
}
```

When the failure was an error result, your result branch has already run by the time the `catch` block executes.